**The `SessionStore` adapter**

A `SessionStore` adapter mirrors Claude Agent SDK session transcripts to shared storage. It is the way to resume sessions across machines or in serverless environments. Without it, resuming by ID depends on the session file existing on the current machine, where Claude Code stores it under `~/.claude/projects/<encoded-cwd>/*.jsonl` or, when `CLAUDE_CONFIG_DIR` is set, under `$CLAUDE_CONFIG_DIR/projects/`.